**`Remove-Item` on system paths in Claude Code**

`Remove-Item` aimed at a system path is denied by Claude Code in every permission mode, and you get no prompt to approve it. This holds when the PowerShell tool is enabled, and it includes `bypassPermissions`, the mode that otherwise runs almost everything without asking. A system path is any of these:

- the filesystem root and its top-level directories
- drive roots, such as `C:\`, and their top-level directories, such as `C:\Users`
- your home directory

System paths are the first case Claude Code tests for this command.